A technical writer maintains a product handbook in markdown, where every topic sits under its own header. She wants an assistant using Claude on Vertex AI to retrieve whole topics rather than arbitrary slices. Her manager also plans to let customers upload their own files later.

The assistant follows the RAG (Retrieval Augmented Generation) pattern, in which documents are split into chunks that get retrieved into prompts. For her handbook, structure-based chunking fits. It splits along a document's natural organization, such as headers in markdown files, or paragraphs and other structural elements in other formats. It works very well when the document structure is guaranteed, as it is for files that she writes herself.

The upload plan runs into its major limitation. Many documents lack consistent structure, and plain text files, PDFs or user-uploaded documents might have no clear markers to split on. For unknown formats, character-based chunking is the safest bet.